**Choosing between the Claude Agent SDK and Claude Managed Agents for a multi-customer product. Does either one let Anthropic see which customer the traffic belongs to?**

Only the Claude Agent SDK does. On Claude Platform, attribution works through user profiles: you create one for each end customer and send its `uprof_` ID in the `anthropic-user-profile-id` header. The Claude Agent SDK and Claude Code can both send that ID if you add it as a custom header. On Amazon Bedrock, contact your Anthropic account team instead of setting the header.

Claude Managed Agents sessions ignore the user profile ID header, so their usage isn't attributed to any end customer. If you serve end customers with Managed Agents, contact your account team.